Removing a Premium seat today does not take it off a Claude Team plan immediately; it remains until renewal, and the monthly Claude API credit might drop after that point. Buying a seat mid-month works with a delay too, since it first counts in the following billing month's credit. However many seats are added, the amount can't exceed $500 USD, which is the cap on the Team plan's pooled API credit balance.